Usage and spend data in a Claude Enterprise account records how members have worked with Claude so far. An admin can use it to set a baseline ahead of the move to unified Claude, which brings chat and Claude Cowork into the same conversation, and then track how spend changes against that baseline. The data can be viewed in Analytics and on the Usage page, or brought into the organization's own tools.